# How to download a file on Claude Platform on AWS

These steps fetch a file's content from the Download File endpoint (`GET /v1/files/{file_id}/content`) on Claude Platform on AWS, using curl.

1. **Set the file ID.** Put the ID of the File in `FILE_ID`. It fills `file_id`, a string and the endpoint's only path parameter.
2. **Set the region.** `AWS_REGION` is used twice: in the host name and in the signing string.
3. **Set the AWS credentials.** The request is signed with AWS SigV4 (Signature Version 4). curl takes `AWS_ACCESS_KEY_ID` and `AWS_SECRET_ACCESS_KEY` through `--user`, and `AWS_SESSION_TOKEN` goes in the `x-amz-security-token` header.
4. **Set the workspace.** `ANTHROPIC_AWS_WORKSPACE_ID` supplies the `anthropic-workspace-id` header.
5. **Run the command.**

```bash
curl https://aws-external-anthropic.$AWS_REGION.api.aws/v1/files/$FILE_ID/content \
    -H 'anthropic-version: 2026-10-21' \
    --aws-sigv4 "aws:amz:$AWS_REGION:aws-external-anthropic" \
    --user "$AWS_ACCESS_KEY_ID:$AWS_SECRET_ACCESS_KEY" \
    -H "x-amz-security-token: $AWS_SESSION_TOKEN" \
    -H "anthropic-workspace-id: $ANTHROPIC_AWS_WORKSPACE_ID"
```

Download File accepts `anthropic-version` and `anthropic-workspace-id` as optional string headers, and this AWS request sends both of them.

Mind the file's expiry. After its `expires_at` has passed, the content is no longer available, and the endpoint answers with HTTP status 404 and the error code `file_expired`.